# Negation in Claude Code Read and Edit rules

Claude Code interprets the path inside a `Read(...)` or `Edit(...)` permission rule as a gitignore pattern. Parentheses match as you spell them, so `Edit(./Finance (2024)/**)` matches a folder called `Finance (2024)`. When the path in an allow rule can't be used as a gitignore pattern, that rule approves nothing.

Gitignore syntax also supplies negation. A deny or ask pattern that begins with `!` removes the paths it matches from the `path` or `./path` rules that come before it. Those two forms are the patterns relative to the current directory. Consider these two entries, in this order, in the `deny` list of a single settings file:

```text
Read(*.env)
Read(!sample.env)
```

Together they block every file whose name ends in `.env`, at any depth, and leave files named `sample.env` unblocked. Order matters, because a `!` rule placed first has no earlier rule to subtract from and carves nothing out.

Three further boundaries apply:

1. **Source.** The exception affects only rules from the same source. `Read(!.env)` in project settings or in `--disallowedTools` can't undo a `Read(./.env)` deny that comes from managed settings or from a different settings file.
2. **Anchor.** A `!` pattern is always read relative to the current directory, even when `/`, `~/`, or `//` comes after the `!`. It therefore can't reach rules anchored with those prefixes, and `Read(!~/notes/public/**)` has no effect on `Read(~/notes/**)`.
3. **Whole directories.** Once a rule blocks a directory as a whole, a negation can't reopen a file within it. With both `Read(secrets/**)` and `Read(!secrets/public/**)` listed, `secrets/public` stays blocked like the rest of `secrets`.